**Q: Let me check my understanding of canva-creator: a LinkedIn post comes out designed and scheduled, but a newsletter comes out as text that I send myself?**

Yes, that matches how the canva-creator skill in Anthropic's small-business plugin splits a campaign into two paths. The Canva (social) path covers Instagram, Facebook, X/Twitter and LinkedIn, and for those channels it produces a Canva design, a caption and a scheduled HubSpot post. The text-only path covers email, whether newsletter, marketing or drip. For email, Claude writes a subject, a preheader and a body, and shows them inline for you to send from your own tool. The HubSpot scheduling requires Marketing Hub Professional; on Starter or Free, the skill exports a CSV instead.